**A colleague told me ZDR-ineligible features never get rejected. Then why did my Messages request with `thread` come back as a 400?**

Message threads are an exception to that rule. Under Legacy ZDR, features that are ineligible for zero data retention (ZDR) generally go through unblocked. For threads, however, the Claude API blocks some `/v1/messages` requests that include `thread`, under both Legacy ZDR and Enterprise Frontier Safeguards (EFS ZDR, in beta). The response is a `400` with the error `thread_unsupported_request`.

To fix it, drop `thread` and send the full conversation in the request instead. That makes it a standard Messages API call, which is ZDR eligible. The block applies to some thread requests rather than all of them, but message threads aren't ZDR eligible even when a request is accepted.